**`ANTHROPIC_OPEN_TELEMETRY_TRACES_MAX_CONTENT_BYTES` and its code equivalents**

`ANTHROPIC_OPEN_TELEMETRY_TRACES_MAX_CONTENT_BYTES` is the environment variable that adjusts the content limit on OpenTelemetry spans from the Anthropic SDK. The limit applies to each span, and 0.75 MB is the default. In code, the same option is `traces.max_content_bytes`, written `traces.maxContentBytes` in TypeScript, Java and PHP, `Traces.MaxContentBytes` in C#, `option.WithOpenTelemetryTracesMaxContentBytes()` in Go and `Traces::max_content_bytes()` in Rust. A client that is passed `open_telemetry` overrides the variable.